An online furniture shop uses the Claude API for two jobs: a live shopping assistant, and an overnight script that rewrites product descriptions. The script fires ordinary requests one after another, though nobody reads its output until morning. The developer wonders how much a slower, cheaper route could save.

Batch processing suits the overnight job, because it lowers cost while adding latency. Its savings ceiling, the most it could save, is 50% of the spend on standard-tier traffic that no one is waiting on. Suppose the shop's usage and cost reports show $2,000 a month, of which $600 is the overnight script. The ceiling is $300, half of $600, not half of the whole bill. The shopping assistant is excluded because customers wait on its replies. The developer confirms the batch discount on Anthropic's Pricing page before computing the figure.